A newly hired engineer at a seed catalog retailer hears that colleagues run agents on a server inside the company network, using the in-house stock tools. She wants to work on the same setup and isn't sure how to get in.

The product is self-hosted Claude Managed Agents, whose server connects from inside your network to Model Context Protocol (MCP) servers that give agents tools. Access is by request, and there are two paths.

An organization without access contacts its Anthropic account team to request it. A person who belongs to a Claude Console organization that already has access signs in to the Claude Console at https://platform.claude.com and switches to that organization.

If her colleagues' Console organization has access and she is a member of it, signing in and switching is her route. Otherwise, the request goes to the Anthropic account team.